An executive assistant using Cowork wants to stop confirming every time Claude updates a record through a connected tool. His admin already set that connector to "Always allow" on his Claude Enterprise custom role, yet he still can't choose "Always allow" for the tools that write data.

A second control is involved. Whether members can set "Always allow" on write-capable connector tools in Cowork is additionally governed by an organization setting named Allow "Always allow" for connector tools. That setting is off by default, and role grants can't override it, so no edit on the role's Connectors tab will solve his problem. For him to skip confirmations on those write tools in Cowork, the organization setting has to be turned on as well as the role granting the connector at "Always allow."